Before agentic coding tools, the longest timed stage of building software was implementation and coding, at weeks to months. Around it sat requirements and planning (days to weeks) and system design (weeks) beforehand, then testing and QA (days to weeks), code review (days), deploy and release (days), monitoring and observability (ongoing), and feedback and iteration (continuous). These eight stages and durations make up the traditional software development lifecycle (SDLC) in Anthropic's 2026 Agentic Coding Trends Report.